**Keeping the cached prefix intact while reporting time**

Prompt caching on the Claude API stops the same prompt prefix from being reprocessed, and that depends on the prefix matching from one request to the next. An agent loop that tells the model how long a task has run therefore leaves old time stamps untouched and writes a new one only on the latest message. Because the model may run past the limit regardless, your code should also end the task after a set number of seconds. The stamp is known as the clock, and the coded stop paired with it is the timeout.